Short on time, a plumbing contractor opens last spring's proposal and starts pasting paragraphs into a new bid. He wonders whether that is a risky shortcut.

The grant-rfp-writer skill in Anthropic's small-business plugin encourages reuse but names three reliable failures that come with copied text. The wrong agency name survives. An outdated number survives. The requirement the paragraph answered last time is not the one being asked now. Any of the three reads as carelessness to an evaluator. The skill's bad example is a sentence addressed to the Department of Veterans Affairs that sits in a submission to the Army Corps of Engineers.

Its advice is to "reuse aggressively," then read every reused paragraph against the current requirement and the current recipient before it stays. The contractor can keep pasting, provided each paragraph passes both of those checks.